An "@" selection in the CLI application of the Claude Academy course "Introduction to Model Context Protocol" pulls an MCP resource into the user's message. After the user chooses a resource, which is information exposed by the MCP server, the application puts the resource content directly into the prompt. It then sends the whole prompt to the AI model, and no additional tool calls are required to get that content to the model.